When a response must run longer than a synchronous Messages API limit such as 128K tokens, the Message Batches API has a beta option that allows up to 300k output tokens. It applies to Claude Haiku 5.5, to Claude Sonnet 4.6, 5, and 5.5, and to Claude Opus 4.6, 4.7, 4.8, 5, and 5.5. Claude Fable 5.2 is absent from that set of models. The option is enabled with the beta header `output-300k-2026-03-24`.